**Gaps that close and gaps that stay: when to re-fetch Claude Enterprise analytics**

Fetching a date again from the Claude Enterprise Analytics API helps with some incomplete numbers and does nothing for others.

*Re-fetching helps with recent cost and usage.* Some usage and cost from the most recent hours has neither a product nor a user yet. A report grouped by `product` lists it under `product: null`, and `user_usage_report` and `user_cost_report` exclude it. A later data refresh assigns the product, along with the user if there is one. Overwrite the stored rows for those days, because merging old and new rows counts one cost twice.

*Waiting helps with the newest Cowork call count.* Cowork cloud sessions run in Anthropic-managed environments instead of on the user's machine. For them, `connectors_used_count` in user activity can be low on the most recent available day until the following day's data arrives.

*Re-fetching does not help across November 9, 2026.* Before that date, `connectors_used_count` lacks most successful cloud-session calls in `cowork_metrics` and `chat_cowork_unified_metrics.sessions`. Those dates are not restated, so the count steps up on November 9 with no change in use.

*It does not help across December 14, 2026, either.* In connector usage, earlier values of `distinct_user_count` and `unclassified_call_count` omit most cloud-session use and are not restated. On December 14, both can rise while `read_call_count` and `write_call_count` can fall, as some calls become unclassified.

A sync job should therefore refresh a trailing window of recent days. For the two fixed dates, it should mark the boundary and keep totals from either side out of the same comparison.